# Reading checklist: what a Compliance API activity type name does and does not say

Check these points before building a report on `GET /v1/compliance/activities`, where `activity_types[]` filters an organization's activities by type.

- [ ] **"Updated" may include creation.** `platform_workspace_rate_limit_updated` is logged when a workspace rate limit is created as well as when it is changed. Deleting the limit is `platform_workspace_rate_limit_deleted`, and an update to the workspace itself is `platform_workspace_updated`.

- [ ] **"Retention enabled" refers to an override.** `platform_workspace_inference_data_retention_enabled` means that the zero data retention override was enabled for a workspace.

- [ ] **"Added" may not mean new.** For an RBAC (role-based access control) custom role, a request writes one `rbac_role_permission_added` activity per permission it asks for, counting those the role already had. `rbac_role_permission_removed` likewise counts permissions that were already absent. Because of this, a retry still leaves a complete audit record.

- [ ] **Recharge and reload are separate families.** Auto-recharge for an API prepaid organization uses `prepaid_auto_recharge_updated` and `prepaid_auto_recharge_disabled`. Auto-reload of prepaid usage credit uses `prepaid_extra_usage_auto_reload_enabled`, `prepaid_extra_usage_auto_reload_disabled` and `prepaid_extra_usage_auto_reload_settings_updated`. A filter on one family does not select the other.

- [ ] **Consent is per entity.** `user_consent_recorded` shows a user granting consent for one specific entity, such as consumer health consent for an MCP server. `user_consent_revoked` shows the user revoking a consent granted earlier for a specific entity.

A report on both ways that automatic top-ups were turned off needs two values:

```http
GET /v1/compliance/activities?activity_types[]=prepaid_auto_recharge_disabled&activity_types[]=prepaid_extra_usage_auto_reload_disabled
```